**This machine hosts more than one self-hosted Claude Managed Agents Compose stack. How do I erase mine for good without hitting the others?**

Full erasure of agents, sessions and their files takes two commands, database first and session volumes second:

```bash
docker compose down --remove-orphans -v
docker volume rm $(docker volume ls -q --filter label=cma-server.project=cma-server)
```

Both depend on the Compose project name. If you set your own, export it as `COMPOSE_PROJECT_NAME` before running anything, and in the second command put that name in place of `cma-server` after `project=`. Skip either change and the commands can delete another stack's data. The deletion is permanent, so check the name before you run them.